A conference organizer is planning a panel on change in the power industry and wants a quotable view from someone inside an energy company about where generative AI actually helps.

Dr. Sean Otto, Senior Director of Data Science and Analytics at AES, gave one in Anthropic's case study of AES's use of Claude on Google Cloud for safety audits. "The power of GenAI is in process improvement," he said. Otto envisions AI driving positive change in a traditionally conservative industry: "AI is important because it's driving innovation and pushing people to question traditional ways of doing things. We're reimagining processes that have been unchanged for decades." AES's audits illustrate his point, since automating them with Claude lets the company redirect its focus to innovation and expansion in renewable energy.